**`EagerInputStreaming` and its other spellings across Claude SDKs**

`EagerInputStreaming`, `.eagerInputStreaming(true)`, `'eagerInputStreaming' => true` and `eager_input_streaming:` are all forms of one setting. In the Go, Java, Ruby, C# and PHP Claude SDKs it is a field on the tool param type, the type that describes a user-defined tool, and it tells the Claude API to stream that tool's input without buffering it on streamed requests. Ruby tools written as `BaseTool` subclasses for the beta tool runner declare it this way:

```ruby
tool_options eager_input_streaming: true
```